**Q: Does `tool_choice` auto mean Claude picks exactly one tool?**

It doesn't limit Claude to one. On the Claude API, `auto` is the default `tool_choice`, and parallel tool use is also on by default. With both defaults in place, Claude can call any of the tools you specified in the request, or more than one of them in a single assistant turn. This holds as long as you haven't set `disable_parallel_tool_use`.

In the Anthropic Python SDK, where `client` is `Anthropic()` and `weather_tool` and `time_tool` are your tool definitions:

```python
response = client.messages.create(
    model="claude-sonnet-5-5",
    messages=[{"role": "user", "content": "What's the weather and time in San Francisco?"}],
    max_tokens=1000,
    tool_choice={"type": "auto"},
    tools=[weather_tool, time_tool],
)
```

In the Claude Cookbook's recorded run, this request led `claude-sonnet-5-5` to call both tools in one turn.